An operations agent kicks off a database backup, tells the engineer that it has started, and exits. The backup finishes minutes later, yet Claude never reports the outcome. The loop was written to quit as soon as Claude finished speaking without asking for a tool.

That exit condition does not work with async tools on the Claude Messages API, where the application first answers a slow call with `status: "running"` and delivers the real `tool_result` later. Claude can return `stop_reason` `end_turn` while a call is still running, and a loop that stops there never sends the call's result. The loop should keep going until no call is running. The API does not report which calls are running, so the application keeps track itself. At `end_turn` with the backup still open, it waits for the result and sends it in a `user` message.